**A screenshot arrives in a text-only chat**

Twenty text turns go smoothly with the Claude Messages API holding the conversation, then the user uploads a screenshot and the next request fails with a 404. The first image in an image-free conversation is one example of content that the stored conversation can't accept. The same unexplained 404 follows expiry or an unstored previous turn, among other causes. For a message thread (beta) continue request, the failure is identified by:

```
error.details.error_code: "thread_not_found"
```

Resending the full conversation in a new create request is the recovery.